**`allowedHttpHookUrls` (Claude Code setting)**

`allowedHttpHookUrls` limits which URLs Claude Code's HTTP hooks can target. Its value is an array of URL patterns in which `*` is a wildcard. The key is unset by default, so any URL is allowed until you define a list. The example below permits any URL under `https://hooks.example.com/` and any `http://localhost` URL:

```json
{
  "allowedHttpHookUrls": ["https://hooks.example.com/*", "http://localhost:*"]
}
```

To cover hooks that your organization deploys, the key must be set in managed settings.